A developer running a news-digest pipeline wants its existing non-human account to have access to the "Digest" project on Claude Platform. She searches for a place to attach it, and she also wants to see which such accounts the project already has.

That account is a service account, and the project is a workspace, a unit that organizes API usage. Service accounts are added to workspaces on the Service accounts page in the Claude Console, at `platform.claude.com/keys/service-accounts`. She selects **Add to workspace**, either in the account's menu or on the account's own page. Filtering the list by workspace shows the accounts in Digest.

Permissions matter for this step. The person adding the account must be an organization admin, or an organization developer who is a Workspace Admin in that workspace. Holding Workspace Admin without the organization developer or admin role is not enough.